**Q: A colleague claims a small shop often has better odds working under a big contractor than bidding for the main contract itself. Any truth to that?**

Your colleague agrees with the grant-rfp-writer skill in Anthropic's Small Business plugin. The skill's `opportunity_sources.md` reference says large prime contractors (the companies holding the main contract) carry small-business subcontracting obligations and publish opportunities on their subcontracting pages. It describes those pages as "Consistently under-worked by small businesses, and often a better win rate than bidding prime." Note the word "often": the reference does not promise better odds every time. It lists these pages as one of four places to look for federal contracting work, alongside SAM.gov, DLA DIBBS and agency-specific portals.